A price-comparison agent in Go calls a store lookup tool dozens of times per session. Every product listing it fetched stays in the conversation, although only the latest few matter. The developer has been deleting stale entries from the message slice by hand.

Context editing, a Claude API beta, includes an edit that clears old tool results. In the Anthropic Go SDK he calls `client.Beta.Messages.New` and sets these fields on `anthropic.BetaMessageNewParams`:

```go
Betas: []anthropic.AnthropicBeta{anthropic.AnthropicBetaContextManagement2025_06_27},
ContextManagement: anthropic.BetaContextManagementConfigParam{
    Edits: []anthropic.BetaContextManagementConfigEditUnionParam{
        {OfClearToolUses20250919: &anthropic.BetaClearToolUses20250919EditParam{
            Trigger:      anthropic.BetaClearToolUses20250919EditTriggerUnionParam{OfInputTokens: &anthropic.BetaInputTokensTriggerParam{Value: 30000}},
            Keep:         anthropic.BetaToolUsesKeepParam{Value: 3},
            ClearAtLeast: anthropic.BetaInputTokensClearAtLeastParam{Value: 5000},
        }},
    },
},
```

`Trigger` here is expressed in input tokens, `Keep` in tool uses, and `ClearAtLeast` in input tokens. The numbers 30000, 3 and 5000 are example values that he can adjust for his agent.